**No error, no entry, and the reasoning is still gone**

Check the outgoing request bodies when you suspect a conversation on `claude-sonnet-5-6` has lost earlier reasoning but the Claude API reports nothing. If they hold no `thinking` blocks, your code isn't sending thinking back, and that cause is never recorded as an entry. The other four causes of error-free loss are a move to another account, a model switch, a batch item, and the `"drop_block"` setting that discards invalid thinking. Each of those leaves an entry when the request carries the beta header `thinking-binding-controls-2026-08-01`.